**How to plan a round of preserved-thinking repairs**

These steps apply to a Claude API integration on a model with preserved thinking, such as Claude Haiku 5.5 or Claude Fable 5.1, where a change to earlier history breaks the `thinking` blocks after it. They assume a slice of test conversations, a replay probe that resends the slice and summarizes each conversation, and the `prefix_diff.py` script.

1. **Score the causes.** Group conversations by the pattern in their first-break diagnosis and total `distinct_dropped_blocks` within each group. Both values appear in the probe's per-conversation summary, and the total represents turns of reasoning lost.
2. **Start with the largest total.** Timing weighs heavily here, because more blocks are lost the sooner a conversation breaks. A turn-2 break in every conversation outranks a turn-30 break in a tenth of them.
3. **List the individual edits.** Run `prefix_diff.py` on each conversation's first-break pair, the two requests between which history first changed. Every edit gets an attribution line, such as `messages[0] (user) content[0] (text) changed` or `system[0] changed at char 78`.
4. **Fix and check the pair diff.** This comes before any other measurement.
5. **Rerun the probe once the pair is clean.** Use the same slice, and compare the fraction of conversations with a break and the first-break turn against the previous kept state.
6. **Rerun the quality eval where it applies.** It is needed when an eval exists and the change belongs to the behavior-affecting kinds.